**True or false: five claims about async tools**

Each claim concerns Claude Managed Agents (beta) sessions with async tools, in which scripts that the agent starts can hold tool calls open.

**1. Typing "yes, go ahead" in a `user.message` approves a call that awaits confirmation.**
False. A message doesn't allow a call and doesn't deny one. It also closes no call and ends no script, except after some stops.

**2. Everything the agent writes reaches the client as an `agent.message` event.**
False. Text that shares a response with the start of a script or a wait might never get that event, and a reply to the user is no exception. Sending a message that asks for a report improves the odds while scripts are open.

**3. The agent can end one script of the primary thread and leave the rest.**
True, but not guaranteed. Asked by a `user.message`, the agent can list the thread's open scripts and end one, and the server closes that script's open calls. The agent might not comply, so a script that has to end calls for a `user.interrupt` event.

**4. A `system.message` sent with a call's result always applies after the agent has read the script's output.**
False. It can take effect earlier.

**5. After a reconnect, some open calls from an idle thread can be left unanswered.**
True. If the thread's latest `session.thread_status_idle` event has `retries_exhausted`, the server closes those calls when the thread next runs. The event's `session_thread_id` identifies the thread (`sessionThreadId` in Java, `sessionThreadID` in PHP, `SessionThreadID` in C# and Go).